`work_id`, `environment_id`, `session_id`, `environment_key` and `work_secret` are the five arguments that a Python drain loop gives `handle_item` in a Claude Managed Agents self-hosted environment. `work` is the claimed item yielded by `async for work in client.beta.environments.work.poller(...)`, and the call is awaited once per item.

```python
await client.beta.environments.work.worker(workdir="/workspace").handle_item(
    work_id=work.id,
    environment_id=environment_id,
    session_id=work.data.id,
    environment_key=environment_key,
    work_secret=work.secret,
)
```

The session ID comes from `work.data.id`, not `work.id`. Dropping `work_secret` makes sessions with memory stores fail at claim time.